`session_rate_limited_error` is an error type on a deployment run, the record that Claude Managed Agents (beta) writes each time a scheduled deployment attempts to start a session. It means session creation received a rate-limit response. The failed run is recorded immediately and is not retried; the schedule makes its next attempt at the next scheduled occurrence. Rate limits on the underlying API calls inside a session are a separate matter, which the session handles itself.